**Comparing the two tool families of the Reprise plugin**

The Claude marketplace listing for Reprise, a plugin for product tours and live sales demos, names its tools with one of two prefixes: `clone_` or `injection_`. In most names a second word marks a smaller group within the family.

| Family | Group | Listed tools |
|---|---|---|
| `clone_` | debug | `clone_debug_errors`, `clone_debug_routes`, `clone_debug_start`, `clone_debug_stop` |
| `clone_` | request | `clone_request_analyze`, `clone_request_content`, `clone_request_content_write`, `clone_request_get`, `clone_request_search`, `clone_request_set_active` |
| `clone_` | snippet | `clone_snippet_compare_routes`, `clone_snippet_read`, `clone_snippet_write` |
| `clone_` | other | `clone_get`, `clone_list`, `clone_path_get`, `clone_session_end` |
| `injection_` | adapter | `injection_adapter_read`, `injection_adapter_write` |
| `injection_` | capture | `injection_capture_analyze`, `injection_capture_build`, `injection_capture_inspect` |
| `injection_` | dataset | `injection_dataset_add_sources`, `injection_dataset_create` |

The `clone_` family is the larger of the two, with seventeen listed names against seven for `injection_`. Its biggest group is the set of six request tools, followed by the four debugging tools. The snippet group has three names, and four more `clone_` names stand outside those groups. On the `injection_` side, the capture group has three tools, while the adapter and dataset groups have two each.

A few naming patterns cross the family line. Each family has a read and write pair: `clone_snippet_read` and `clone_snippet_write` in one, `injection_adapter_read` and `injection_adapter_write` in the other. Each also has a name ending in `analyze`, namely `clone_request_analyze` and `injection_capture_analyze`. The word `routes`, by contrast, appears only in `clone_` names, once among the debugging tools and once among the snippet tools.